A connector declared in `.mcp.json` is not necessarily working, and showing it as confirmed would mislead a user into believing something is wired up when it isn't. To prevent that, Anthropic's `employment-legal` plugin reserves the ✓ mark for integrations where an MCP tool call has really succeeded. Anything configured but not yet tested is shown as ⚪ with a single line explaining how to confirm it. These instructions to Claude appear in the `cold-start-interview` skill in the claude-for-legal repository.